**My cloud account shows “In progress” in the Verification Portal, and a teammate's shows “Taking longer than expected”. I take it neither one got linked and we need to redo them?**

Both accounts are already linked. These two statuses on the **Linked accounts** page of Anthropic's Verification Portal describe what follows the link: Anthropic sharing your existing user profiles with the account.

**In progress** says the sharing is still under way, and all you do is wait. **Taking longer than expected** says the sharing has stalled, though the link itself is in place. Should your teammate's account stay in that state, they should get in touch with your account team or Anthropic support.